**Session spend limits in Claude Managed Agents**

Session spend limits are an API feature of Claude Managed Agents that Anthropic announced on August 7, 2026. The feature lets a developer attach a budget to a session, so that the session can be left running without an open-ended bill. That budget is a hard cap on spend at list rates. Once a session reaches it, the session pauses instead of starting new model requests.